Anthropic's Messages API gives direct model prompting access: the application sends messages to a Claude model and receives a response. That makes it the best fit for custom agent loops and for work that needs fine-grained control. The other way to build with Claude is Claude Managed Agents, a pre-built, configurable agent harness that runs in managed infrastructure and suits long-running tasks and asynchronous work.